Some products built on the Claude API give their end users (people outside the company who use the product or service) no way to prompt or direct the model. In that situation, hold off on creating user profiles, the per-customer records for attributing requests, until you have asked your Anthropic account team. General doubt about whether your platform needs profiles goes to the same team, or to Anthropic support if you have no account team.